The plugin-dev command-development skill has a documented list of triggers. Claude Code activates it when a user asks to "create a slash command", "add a command", "write a custom command" or "define command arguments". Questions about "command frontmatter", YAML configuration or "bash execution in commands" also activate it. The remaining triggers are a need to "organize commands" or use namespacing, a wish to create commands with file references, and a need for command development best practices.